To call Claude in Microsoft Foundry from Python with Microsoft Entra ID tokens in place of an API key, give the client an object that supplies tokens. Passing `DefaultAzureCredential()` and `"https://ai.azure.com/.default"` to `get_bearer_token_provider` creates that object, and the message request afterward is an ordinary one. This approach is the token provider pattern, connected to `AnthropicFoundry` through `azure_ad_token_provider`. The value `example-resource` stands for your Foundry resource name.

```python
from anthropic import AnthropicFoundry
from azure.identity import DefaultAzureCredential, get_bearer_token_provider

token_provider = get_bearer_token_provider(
    DefaultAzureCredential(), "https://ai.azure.com/.default"
)
client = AnthropicFoundry(
    resource="example-resource",
    azure_ad_token_provider=token_provider,
)
message = client.messages.create(
    model="claude-opus-5-6",
    max_tokens=1024,
    messages=[{"role": "user", "content": "Hello!"}],
)
```